**I'm guessing Anthropic's product-management plugin includes Google's tools for mail and scheduling, with Microsoft as the alternative. Did I get that right?**

Yes. The product-management plugin in the anthropics/knowledge-work-plugins repository treats scheduling and mail as two separate categories, each with a placeholder that stands for whatever tool you connect. For `~~calendar`, the included MCP server is Google Calendar. For `~~email`, the included server is Gmail. Microsoft 365 is listed as the other option in both cases, and it is the only alternative named for either category. So a team on Google's tools matches the included servers, while Microsoft 365 is the named alternative for calendar and email alike.